**Q: Does the cheaper Claude Haiku 5.5 have a smaller context window or shorter responses than Claude Opus 5.6?**

It doesn't. All four of the latest models, Claude Fable 5.2, Claude Opus 5.6, Claude Sonnet 5.6 and Claude Haiku 5.5, have a context window of 1M tokens. They also share a max output of 128K tokens.

That 128K figure is the limit on the synchronous Messages API, so it is the number to plan around for ordinary, non-batch calls. Since both limits match across the lineup, moving a synchronous workload from Opus 5.6 to Haiku 5.5 gives up neither context size nor maximum output length, and you can choose between them on task fit, speed and price.